The AngelList plugin for Claude has tools for capital accounts, capital calls, distributions and financial statements, and each of the four comes in a get form and a list form. Capital accounts have `get_capital_account` and `list_capital_accounts`. Capital calls have `get_capital_call` and `list_capital_calls`. Distributions have `get_distribution` and `list_distributions`, and financial statements have `get_financial_statement` and `list_financial_statements`. The plugin is built on AngelList MCP and is aimed at fund managers.